**Q: How long does my job have to page through a local session's messages?**

We throttle our exporter heavily, so one pass over `GET /v1/compliance/apps/sessions/local/{session_id}/messages` in the Claude Compliance API can run a long time. Is there a deadline?

**A:** Yes, 24 hours. The clock starts when the walk begins, a walk being one pass through the pages, and its `page` cursors expire when that time is up. Size your throttle so that a session finishes inside the window. If you miss it, you get a 400 `invalid_request_error`, and the only remedy is a new walk with no `page` parameter. That walk reflects the retention boundary in effect when it starts, so any messages that aged out of the retention period in the meantime are no longer returned.